To save time, a developer at a film production house wrapped the whole asset-management backend as one server for Claude, skipped sign-in, and reasoned that an encrypted link from Anthropic was protection enough. Editors only need to search clips.

An MCP tunnel in Claude Enterprise leaves three tasks to the organization. First, require OAuth on each MCP server: the tunnel doesn't authenticate to the servers, and Claude can call a route on behalf of any member. Second, limit each MCP server to the tools that its purpose requires, which here means clip search without the deletion tools. Third, restrict network access to the proxy and the MCP servers. The proxy, which decrypts requests and forwards them along routes, doesn't authenticate its caller, so any process able to reach it can reach the servers behind it.